# The architecture of the Claude Science desktop app

The Claude Science desktop app is client-side software. An organization installs it and runs it on computers that the organization controls, and Anthropic supplies the Claude models that the app calls. Research data ends up in three places.

**The computer.** A local folder on the machine running the app holds conversation history, project files, artifacts, saved memory, most settings, and stored credentials. Anthropic neither hosts nor syncs this folder.

**Anthropic.** Each time Claude responds, the app sends a request over TLS, signed in with the member's Claude account. The request carries the conversation so far: the member's prompts, the contents of any files Claude has read (PDFs among them), code and command output, connector results, images shown to Claude, and recalled memory facts. Anthropic keeps these requests as model-call logs. A project file is therefore stored locally, but its contents reach Anthropic once Claude has read it.

**Connected services.** Jobs, files, and queries bound for SSH hosts, a Modal account, scientific model endpoints, or cloud storage travel directly from the computer or from the organization's own compute. The same holds for the external services called by local connectors (Featured and custom), sandboxed code, and remote jobs. This traffic does not pass through Anthropic.

The standalone app has closed, and Claude Science is now in Claude. Access ended on December 16, 2026, or January 8, 2027 for Enterprise. Saved work is not deleted, but it does not move automatically, so users add it to Claude at claude.ai/move-claude-science.